A Go developer using dynamic workflows in the Claude Managed Agents beta may see an error event whose `WorkflowRunID` is `""`. That value means no run was created; it is Go's form of a `null` `workflow_run_id`, which Java shows as `Optional.empty()`, Ruby as `nil` and Python as `None`. Details are in `error`, spelled `Error` in Go and C#. Refused starts share this event type with errors of workflow runs, and its name is `workflow_run.error`.